**`reason=repository-inside-service-directory` and `reason=service-directory-inside-repository`**

These two reasons appear on the usage line that `scheduled_review.py` prints when it refuses to start. The script is the Claude Cookbook's scheduled repository reviewer, written with the Python Claude Agent SDK, and its service directory is the folder it runs from. The first reason means the repository under review sits inside that folder, as happens with `python scheduled_review.py demo_repo` run from the recipe's own directory. The second means the folder sits inside the repository. Keeping the service directory outside the repository protects the session file from clean checkouts and branch switches and keeps it out of the reviewer's reading.